Writing out whole sample answers has stalled a developer at a ticketing platform. His Claude assistant needs guidance for recurring situations, yet most replies depend on the document at hand and can't be scripted to the last word.

A scenario guideline, meaning a situation paired with its expected response in a role prompt, need not be a finished reply. Anthropic's AcmeBot example, an enterprise chatbot prompt for Claude, uses both styles. Two guidelines give only opening words that trail off: "Per ISO/IEC 25010, we prioritize..." for questions on best practices, and "To ensure accuracy, please clarify section 3.2..." for an unclear document. The third, for questions about AcmeTechCo IP, is a complete sentence: "I cannot disclose TechCo's proprietary information." He can do likewise, writing an opening phrase where the content varies and a full sentence where one fixed line covers the case.